Writing the create, continue and replay logic by hand is the route for Rust applications that use message threads (beta) on the Claude Messages API. The application keeps its own copy of every message, leaves `system` and `tools` off continue requests, and resends the full conversation on `thread_not_found`. The reason is that the Rust SDK offers the `thread` request parameter without the thread helper found in the Python, TypeScript, Go, Java, C#, PHP and Ruby SDKs.